Two friends have a weekend to finish a game jam entry, and their to-do list is scattered: place enemies in the level, fix some gameplay logic, make a glowing surface, build a health bar, animate an intro and check that nothing broke. They want to know which of these jobs Claude Code can carry out inside the editor.

The Unreal Engine Skills plugin connects Claude Code to Unreal Editor through the Model Context Protocol, and its listing names these actions:

- spawn actors
- edit blueprints
- author materials
- build UI widgets
- script Sequencer animations
- configure Niagara VFX
- set up Control Rigs
- wire up Gameplay Ability System logic
- run automation tests

All of them can be requested from the terminal. With the editor's MCP server running, the pair can describe each job to Claude in plain language, for example "Spawn a BP_Enemy at the player start location."